**Human intervention in a Managed Agents session from the command line**

An agent in a Claude Managed Agents session works through messages and tool calls, and a person sometimes has to step in. The `ant` CLI offers `ant beta:sessions connect` for this, in version 1.32.0 and later. The command joins a session that already exists, loads the transcript, and keeps it up to date as the agent proceeds.

```bash
ant beta:sessions connect sesn_011CZkZAtmR3yMPDzynEDxu7
```

The terminal view supports three kinds of intervention, each delivered to the session as an event.

The first is a message. Whatever is on the input line goes out as a `user.message` event when you press Enter. Alt+Enter or Ctrl+J adds a line break without sending.

The second is an interruption. If the agent is running and heading the wrong way, Esc issues a `user.interrupt` event.

The third is a ruling on a tool call, and here the session is waiting on you. A call is held for approval in two circumstances: its policy is `always_ask`, or its policy is `auto` and the server reached no determination. The input line then reads **Allow tool call?** and offers **Yes**, **No**, and **No, and tell the agent why**. Whichever you pick, the CLI sends a `user.tool_confirmation` event. The last choice lets you type a reason, such as "run the tests before editing that file", and the CLI places that text in the event's `deny_message`.